Rula is listed on the Claude marketplace at claude.com as a connector that can be added to Claude. Its purpose is to help a person find a mental health provider who takes their insurance. The listing states that the Rula Connector is not for use in emergencies. It directs anyone experiencing emotional distress or a suicidal crisis to call or text 988, and anyone with a medical emergency to call 911.